`com.anthropic.models.messages` is the package of the Anthropic Java SDK that contains non-beta request and response types for the Claude API. Among its contents are `MessageCreateParams`, `Model`, `Message`, `StopReason` and the classes whose names begin with `StructuredMessage`. The non-beta client path, `client.messages()`, works with the types in this package.

```java
import com.anthropic.models.messages.MessageCreateParams;
import com.anthropic.models.messages.Model;
import com.anthropic.models.messages.Message;
import com.anthropic.models.messages.StopReason;
```